**A 200-unit preview ending in an ellipsis**

A tool's arguments that stop after 200 UTF-16 units and end in an ellipsis are how an older Claude Code client shortens a relayed approval prompt. The same clients pass the call's summary to the channel's MCP server without sanitizing it. In field terms, `input_preview` is truncated and `description` arrives raw. This handling belongs to versions earlier than v2.1.211, whereas v2.1.211 or later sanitizes both fields and relays text whole up to 3,500 code points. Channels remain a research preview feature.